**My agent needs to pull from a private repo and query our database. How do I give it access without handing it the passwords?**

Agents built with Claude Code or the Agent SDK often need authenticated access beyond the Claude API, typically to git repositories, databases and internal APIs. You have two main ways to provide it while keeping the secrets out of the agent's reach.

The first is custom tools: an MCP server or custom tool passes the agent's requests to a service outside its security boundary, where credentials get added. The second is traffic forwarding: a TLS-terminating proxy decrypts the agent's HTTPS traffic, modifies it (for example by injecting credentials), re-encrypts it and sends it on. Custom tools avoid TLS interception, while forwarding covers any HTTP-based service at the cost of managing certificates.